A game developer wants an agent that helps her players troubleshoot mods. It isn't a weekly chore, and she suspects that rules it out. Under Q1 of the interview in launch-your-agent, Anthropic's Claude Code skill for building on Claude Managed Agents, it does not. The question is "Tell me about yourself and what you'd like to build."

Q1 listens for two things: a job with real judgment-and-tool work in it, and inputs the founder can actually provide. Recurrence is not a requirement and only decides the cadence question later, in Q5. The skill counts "this is for my product / my users" as just as good a starting point as "this eats my week".

Her answer maps to the agent's `name`, the core of its `system` prompt, and one archetype: ops chore, research-analyst, product probe or customer-facing worker.